**`sub` vs `email` in a Google identity token: which one does the Anthropic federation rule need, and where does `sub` come from?**

Both. For Workload Identity Federation to the Claude API, the rule should match the two claims together. The `email` claim is the service account's readable address. The `sub` claim is the account's numeric unique ID, a value Google never reuses.

You can look up the number with the gcloud CLI. Replace the address below with the email of the service account attached to your workload:

```bash
gcloud iam service-accounts describe inference-worker@my-project.iam.gserviceaccount.com --format='value(uniqueId)'
```

Put the full output in the rule's `claims.sub` and the address in `claims.email`.